**Our design system moved into Claude, but I'd kept tweaking it on the old Claude Design site. Why don't I see those tweaks in Claude?**

Those changes didn't move. When a design system goes from standalone Claude Design (claude.ai/design) to Claude, the original isn't removed from the standalone version, but design systems that have already moved are read-only there for everyone. If you kept editing the standalone copy after its move, none of that work reached Claude. You'll need to open the design system in Claude and make the same changes again there.